**A plain-text `document` block in a tool result**

The `document` block type lets a Claude API `tool_result` return a document to Claude. For plain text, its `source` has `type` set to `text`, `media_type` set to `text/plain`, and the text itself in `data`:

```json
{
  "type": "tool_result",
  "tool_use_id": "toolu_01A09q90qw90lq917835lq9",
  "content": [
    { "type": "text", "text": "The weather is" },
    {
      "type": "document",
      "source": {
        "type": "text",
        "media_type": "text/plain",
        "data": "15 degrees"
      }
    }
  ]
}
```

Computer use and browser use member results do not accept this block type.